"Our illustrations are protected abroad too, so can't I reuse the same removal letter everywhere?" A publisher's in-house counsel asks this after finding copies on services in Europe, Britain and India.

The takedown skill in the ip-legal plugin of Anthropic's claude-for-legal repository separates two questions. It notes that copyright subsistence, meaning whether copyright exists in the work, is multilateral under Berne. Enforcement mechanics, however, are jurisdiction-specific. The skill names three examples of non-US notice-and-action regimes: the EU Digital Services Act Art. 16, the UK Online Safety Act and the India IT Rules 2021. According to the skill, these differ materially from DMCA §512 in required elements, counter-notice mechanics and liability for misuse. It therefore has Claude flag a non-US provider, content or infringer, since a US DMCA notice may be the wrong instrument or may need pairing with a local regime's notice.